The same field name compiles on one line and fails a few lines later in the onboarding code of a photo-studio booking assistant. The Go developer labeled the customer's credential store with a bare string, then labeled the Slack login inside it the same way.

Both objects belong to Claude Managed Agents: a vault holds credentials for MCP servers, and a credential is one entry in it. Each has a `DisplayName`, but the Go SDK writes them differently. In `anthropic.BetaVaultNewParams` the vault's label is a plain string. In `anthropic.BetaVaultCredentialNewParams` the credential's label is wrapped with `anthropic.String`.

```go
vaultParams := anthropic.BetaVaultNewParams{
    DisplayName: "Alice",
}

credentialParams := anthropic.BetaVaultCredentialNewParams{
    DisplayName: anthropic.String("Alice's Slack"),
    // Auth is set here as well
}
```

The first struct goes to `client.Beta.Vaults.New`. The second goes to `client.Beta.Vaults.Credentials.New`, after the `vault.ID` argument.